# Checklist: do Anthropic's cache duration results apply to my workload?

Before borrowing a prompt caching figure for a Claude API application, go through these checks.

**How long are the gaps between requests?** Short ones left the 5-minute cache unharmed. On Claude Sonnet 5.5's 20-issue triage job, 2-minute pauses kept it 21% to 24% under the 1-hour setting in each run, near the 20% or so implied by the higher 1-hour write price when nothing pauses.

**What share of turns follows a long pause?** The same model's 5-minute setting was 19% cheaper on average with none, 5% more expensive at 5% of turns (within run-to-run variation), and 54% more expensive at 10%.

**Is the difference large enough to trust?** Keep-alive requests refresh a 5-minute entry during a pause, so without pauses none are sent and the strategy equals the 5-minute setting. One Claude Sonnet 5.5 run still showed the two 23% apart. Small gaps in three-run averages are not clear effects.

**How was thinking configured?** Unpaused 5-minute Claude Sonnet 5.5 sessions set no thinking option, leaving the default, and 38% of requests used it. Claude Sonnet 5 did likewise in 41 of 121 uncached and 40 of 120 cached requests. Claude Opus 5.5 at `medium` effort thought in 79%.

**Are you citing the test of changing duration mid-conversation?** That October 21, 2026 test was separate. It ran Claude Fable 5.1, Claude Opus 5.5, Claude Sonnet 5.5 and Claude Haiku 5.5 on the Messages API at `high` effort with adaptive thinking and no tools. Conversations were filler of about 5,000 or 100,000 tokens, with one-word assistant turns and no thinking blocks. A breakpoint on the system prompt was paired with automatic caching or an explicit last-block breakpoint.